**Q: We've had `claude-opus-4-5` in production for ages and I assumed it would stay around. Is there actually a deadline?**

Yes. Claude Opus 4.5 (`claude-opus-4-5`) is deprecated, meaning it is scheduled for retirement, and it retires on 2027-01-22. The suggested replacement is Claude Opus 5.6, model ID `claude-opus-5-6`, so plan the move before January 22, 2027. That date holds for the Claude API, Claude Platform on AWS, Claude Models on Google Cloud (Anthropic managed) and Microsoft Foundry. Amazon Bedrock and Claude Models on Google Cloud (Google managed) set their own schedules. Search your code for the full ID `claude-opus-4-5-20251101` too, since it names the same model.